**Q: We namespace everything with dots, so I planned to call my custom tool `orders.lookup` in `anthropic_beta_bedrock_agent`. Any string works for the name, I assume?**

No, a dot is outside the allowed characters. In the Anthropic Terraform provider's `anthropic_beta_bedrock_agent` resource, which defines a Managed Agents agent on Amazon Bedrock, `tools.custom.name` is made of letters, digits, underscores and hyphens. Its length is 1-128 characters, and it is a unique name for the tool. Either `orders_lookup` or `orders-lookup` fits those rules:

```terraform
tools = [{ custom = { name = "orders_lookup" } }]
```